**CreateCredential and ListCredentials in Claude Managed Agents**

CreateCredential adds a credential to a vault, and ListCredentials lists the credentials in that vault. In Claude Managed Agents (beta), a vault is a store that Anthropic manages for the developer, and a credential is an individual secret within it. Both endpoints are nested under the vault, so each path includes `vault_id`.

```
POST /v1/vaults/{vault_id}/credentials   CreateCredential
GET  /v1/vaults/{vault_id}/credentials   ListCredentials
```

For Python and TypeScript, the SDK methods are `client.beta.vaults.credentials.create` and `client.beta.vaults.credentials.list`.